**Q: Beginner here. I listed our Workspaces with the Anthropic Terraform provider and noticed a field called `external_key_id`. What does it point to?**

It is the ID of the customer-managed encryption key (CMEK) configuration used for that Workspace. When the field is set, data stored for the Workspace is encrypted with the referenced key.

Setting it has a prerequisite: CMEK must be enabled for your organization. The key configurations themselves are created with the External Keys API. In the `anthropic_beta_workspaces` data source the field is read-only, so that is a place to look the value up:

```hcl
output "key_ids" {
  value = data.anthropic_beta_workspaces.all.items[*].external_key_id
}
```